Tariq leads a small team that answers customer tickets in Freshdesk. A friend whose company uses Intercom recommended a Claude plugin for triaging tickets, and Tariq wants to know whether it suits his ticketing system too.

The Customer Support plugin in anthropics/knowledge-work-plugins handles this under its support platform category, written `~~support platform` in the plugin's files. Intercom is the included server for that category. Zendesk, Freshdesk and HubSpot Service Hub are listed as other options, so Tariq's system is named, though it is not the included one.

The reason this works is that the plugin is tool-agnostic. Its `.mcp.json` pre-configures specific MCP servers, but any MCP server in the category works. His friend can use the included Intercom server, while Tariq would connect an MCP server for Freshdesk, which `~~support platform` would then stand for.